The booking assistant of a veterinary clinic rebuilds its `tools` array on every turn, adding a prescription-refill tool once a pet's record is open. Under preserved thinking on the Claude API, a replayed `thinking` block verifies only if the conversation before it is unchanged, and a rebuilt tool list can break that check.

The beta `inline-tools-2026-09-15`, called tool changes by value, removes the need to touch the array. The clinic sends that header and repeats `tools` exactly as the first request sent it, on every request. Each later change, whether a new tool, a changed definition or a withdrawal, is appended to `messages` as one `role: "system"` message. Appending moves nothing that was already sent, so the earlier thinking keeps verifying. The appended messages are then history too, and rewording or deleting one is an edit.